An engineering director at a logistics company has rolled out Claude Code to several teams. Each month, finance asks what it costs, and team leads ask whether it helps. A developer on the internal tools team has been told to feed those numbers into the company's own dashboard automatically, without anyone collecting them by hand.

The Claude Code Analytics API is built for this request. Launched on September 10, 2025, it gives organizations programmatic access to usage metrics for Claude Code, aggregated by day. The metrics include productivity metrics, tool usage statistics, and cost data, so one integration serves both finance and the team leads. Because the figures are daily aggregates, a scheduled job that pulls them once a day matches the granularity of the data.